**Comparing Bluenote's Three Types of Claude-Powered Agents**

Bluenote, a company that builds AI agents for life sciences organizations, created three types of specialized agents using Claude: document processing agents, technical documentation agents and multi-step workflow agents. The table sets out how Anthropic's Bluenote case study describes each one.

| Agent type | Main job | What it handles |
|---|---|---|
| Document processing | Extracts key information from scientific documents in minutes instead of hours | Scans hundreds of pages for critical data points, research findings and regulatory requirements |
| Technical documentation | Creates regulatory documents with proper citations | Study reports, validation documentation and compliance forms needed throughout drug and device development |
| Multi-step workflow | Automates complex processes from start to finish | Analyses, assessments, and document or form generation across multiple stages |

The first two types differ in direction. A document processing agent starts from material that already exists and pulls information out of it. A technical documentation agent produces a new document and attaches citations to it.

Multi-step workflow agents differ in scope. They carry a process through several stages, and they do so with minimal supervision while maintaining strict regulatory compliance.

Long documents appear on both the reading side and the writing side of this work. Hundreds of pages are what the document processing agents scan, and the case study separately reports that Bluenote's agents generate complex multi-hundred-page scientific documents in minutes, complete with in-text tables, figures and citations.